**Risk register for an Agent Skill that applies batch updates**

This register covers a hypothetical Agent Skill, a directory built around a `SKILL.md` instruction file, that reads table schemas and then updates many form fields in a PDF. Each entry pairs a failure with its control.

**Risk 1: a wrong change reaches the document.** Critical operations need validation or verification steps. Here the Skill has Claude write its planned edits to a `changes.json` file, validate that file with a script, apply the edits and then verify the result. This is the plan-validate-execute pattern, which suits batch operations and destructive changes.

**Risk 2: output quality slips without anyone noticing.** Quality-critical tasks call for feedback loops, the second safeguard alongside validation. Specific error messages from the validation script let Claude correct the plan and check it again without touching the originals.

**Risk 3: Claude cannot find a tool.** The environment offers more than one MCP (Model Context Protocol) server, which is the situation in which a tool name without its server prefix is most likely to go unlocated. The control is an instruction that names both parts: "Use the BigQuery:bigquery_schema tool to retrieve table schemas." `BigQuery` identifies the server and `bigquery_schema` identifies the tool.

**Risk 4: a required package is missing.** The instructions list every package that the scripts need, but a list alone proves nothing about the environment. The author verifies availability before sharing the Skill. On the Claude API, which has no network access and no runtime package installation, an absent package cannot be added during the task.

**Risk 5: instructions go stale.** A remark tied to a date or a temporary arrangement will eventually be wrong. Time-sensitive information stays out of the Skill, with one exception: it may sit in an "old patterns" section.